**Q: UI components in commerce-agents: what if one references an id the session never read?**

The id is dropped and reported. In the anthropics/commerce-agents reference agents, a component is first validated, and its products, orders, metrics or changes are then joined from the session's provenance records, which hold the ids the session has seen. An id without provenance doesn't survive that step. The logic lives in `run_presentation` in `commerce_common/presentation.py` and in each role's `enrichment.py`, and the commerce-builder plugin's commerce-trust-safety skill points to commerce-ui-tools on this subject.